Every agent that takes part in a dynamic workflow run uses tokens, which makes runs worth reserving for tasks that need them. In Claude Managed Agents (beta), the place to draw that line is the agent's system prompt. List the large jobs from the agent's own domain, for instance checking many sources or scanning an entire repository, as the ones that get a run. List the small jobs as work the agent does directly. A blanket rule like "always use a workflow run" is never appropriate.